**zoom-apps-sdk and oauth in collaborative Zoom Apps**

The zoom-apps-sdk skill is the primary skill that the Collaborative Apps guide of the Zoom plugin (in Anthropic's knowledge-work-plugins repository) names for building collaborative Zoom Apps, meaning apps whose state is shared among meeting participants. The guide draws on two parts of it: Collaborate Mode and App Communication. A second skill, oauth, handles authentication. The guide writes the order as a skill chain:

```
zoom-apps-sdk (Collaborate + Communication)  -->  oauth (authorization)
```